**Where each field of a blocking response goes**

Tomás, a freelance TypeScript developer, is writing a guard for a client's coding agent on the Claude Agent SDK. His first draft puts the note for the user, the refusal and the reason side by side in one flat object, and he is unsure whether that shape is right.

The guard is a hook, a callback the SDK runs on an agent event such as `PreToolUse` (before a tool call). Its output has two levels. The `systemMessage` field, which is the text the user sees, sits at the top level. The fields `hookEventName`, `permissionDecision` and `permissionDecisionReason` belong inside the nested `hookSpecificOutput` object. With `preInput` being the input cast to `PreToolUseHookInput`, the correct shape is:

```typescript
return {
  systemMessage: "Remember: system directories like /etc are protected.",
  hookSpecificOutput: {
    hookEventName: preInput.hook_event_name,
    permissionDecision: "deny",
    permissionDecisionReason: "Writing to /etc is not allowed"
  }
};
```

Python hooks use the same layout with dictionaries.